# Extended Thinking in Claude: What Comes Back in the Response

Extended thinking is Claude's advanced reasoning feature. It gives the model time to work through a complex problem before it generates an answer, and the reasoning is visible: a user can read it to see how Claude approached the query. The Claude Academy course "Claude with Google Cloud's Vertex AI" teaches the feature for developers who call Claude through Vertex AI.

Turning the feature on changes the shape of a reply. In an ordinary exchange, the application sends a user message containing a text block, and Claude returns an assistant message containing a text block. With extended thinking enabled, the assistant message holds two distinct blocks in sequence. The thinking block comes first and carries Claude's reasoning process. The text block follows and carries the final response. A request such as "Write a short guide on recursion" therefore yields reasoning about the guide and then the guide itself.

Every thinking block also has a `signature` key, whose value is a cryptographic signature. Its job is to establish that the thinking text is unchanged when the message is sent again as part of a later conversation turn. An application that alters the thinking text will see signature validation fail.

There is one case in which the reasoning cannot be examined. Internal safety systems sometimes flag Claude's thinking process, and the assistant message then contains a `redacted_thinking` block in place of the raw thinking text. The reasoning still exists, but it is stored in encrypted form in that block's `data` field. A `text` block with the final response follows the redacted block.